Eighty is the confidence score, out of 100, that an issue must reach before it appears in a review from Anthropic's Code Review Plugin. A finding rated 75, which the plugin's scale describes as highly confident, real and important, still falls short and is dropped. This threshold exists to keep false positives out of what the `/code-review` command reports on a pull request.